When a store deployment of Claude for Outlook fails for an organization, its IT administrator has a second route: uploading the add-in's manifest file directly. One case that calls for this is an add-in that still has not appeared for people 72 hours after it was deployed from the store. The file is at https://pivot.claude.ai/manifest-outlook.xml, and it should be kept in a secure location after download.